**Which model reviews marketplace plugins, and for how long**

`claude-opus-4-8` is the model that reviews each plugin in Anthropic's marketplace policy scan unless a workflow chooses another. Every request gets 300 seconds by default. Because a large plugin is reviewed through several requests, the limit counts separately for each of them. These two settings are the `model` and `scan-timeout-secs` inputs of the `scan-plugins` GitHub Action, found in the anthropics/claude-plugins-community repository.